The Benchling connector for Claude lets users ask complex questions about their research. What comes back, as its Claude marketplace listing describes it, is a structured, traceable answer drawn from the user's own Benchling data. The listing further claims that these answers have "the domain depth that general AI tools can't match."